A workspace that doesn't exist yet isn't covered by an Anthropic approval limited to specific workspaces, so trying to create it with your own Amazon S3 bucket attached can leave you with nothing created. Without Legacy Zero Data Retention (ZDR), make the workspace bucket-free, have your Anthropic account team get it approved, and attach the bucket afterward. With Legacy ZDR, contact the account team instead. In the Claude Admin API, for the Enterprise Frontier Safeguards beta, this case is reported as `grant_required`.